**Changing the page size when listing files on the Claude API**

A plain call to `GET /v1/files`, the Claude API's List Files endpoint, uses a page size of 20 items. An application that wants larger or smaller pages can choose any size from 1 up to 1000, and the query parameter that controls it is `limit`. Requests that select files by ID through `ids[]` cannot also set it, because the two are mutually exclusive. The largest allowed page is requested like this:

```bash
curl "https://api.anthropic.com/v1/files?limit=1000" \
    -H 'anthropic-version: 2026-10-21' \
    -H "Authorization: Bearer $ANTHROPIC_API_KEY"
```